**All our Claude traffic goes through cloud providers, and none of them offers `/v1/user_profiles`. Is per-customer attribution off the table for us?**

It's still possible. Amazon Bedrock, Vertex AI and Microsoft Foundry lack the `/v1/user_profiles` endpoints, yet requests on them can carry a user profile ID, the identifier of a registered end customer. Create the profiles in a Claude API organization; for Bedrock and Vertex AI, an organization on Claude Platform on AWS also works. Before sending any ID, link your AWS account, Google Cloud project or the organization that holds your Foundry resource to that organization.

Limits apply. Foundry supports this only for deployments hosted on Anthropic, and on Bedrock only some models and endpoints take the ID. On Bedrock and Vertex AI, a successful response doesn't confirm that the ID matches a profile.